Which coordinate system does Claude click in when it uses `computer_toolset_20260801`? It is always the pixel space of the screenshots that the application sends back, so the toolset entry for computer use declares no screen dimensions and no display. Stating them is an error, not merely redundant. The Claude API answers with an `invalid_request_error` if the entry carries any of the three display parameters from earlier computer use tool versions, namely `display_width_px`, `display_height_px` or `display_number`.